**Decision guide: does the Givebutter app for Claude cover the task?**

A nonprofit that uses the Givebutter fundraising platform can compare its task with the uses named in the app's Claude marketplace listing.

| If the task is to... | The Givebutter app can... |
|---|---|
| Trace incoming or outgoing money | Look up donations, transactions and payout activity across campaigns |
| Learn about supporters | Find and summarize donor and contact records, giving history and engagement |
| Judge results | Check the performance of a campaign, an event or a fundraising page |
| Report or close the month | Pull the numbers needed for board updates, grant reports and end-of-month reconciliation |

When a task fits one of these rows, the next step is to phrase it as an ordinary question to Claude. The listing supplies models to follow. Someone interested in a campaign's total might ask, "How much did we raise in our spring appeal?" A colleague focused on supporters could ask, "Who are our top recurring donors this year?" or give the instruction, "Summarize new donors from last week."

For anyone who also wants to know what the app adds to Claude, the listing names five tools: `givebutter_query`, `givebutter_load_entity_context`, `givebutter_who_am_i`, `givebutter_help_center` and `givebutter_widget_helper`.